**A request reached my MCP server with a well-signed, unexpired agent token from our self-hosted Claude Managed Agents server, but no rule of mine mentions that agent. Let it through?**

No. An agent token is the short-lived JWT that the server signs to name an agent, and the receiver, whether an MCP server or a gateway, should accept it only when every check holds:

- The signature verifies under a key in your published key set.
- `iss` and `aud` match your issuer URL and the receiver's audience.
- `exp` is in the future, and `iat` is not.
- The header's `typ` is `agent+jwt`, and `token_use` is `agent`.
- An access rule allows `agent_id`.

Your request fails the last check. That rule is needed because any agent's author can ask for a token for your audience.